**Q: What does the first command in plugin-dev's example deployment workflow save, and where does it go?**

In `advanced-workflows.md`, a reference of the plugin-dev plugin's command-development skill (`anthropics/claude-plugins-official`), the initialize command writes YAML state to `.claude/deployment-state.local.md`. This Claude Code slash command declares `argument-hint: [environment]` and `allowed-tools: Write, Bash(git:*)` in its frontmatter. The state has six fields:

```yaml
---
workflow: deployment
environment: $1
branch: !`git branch --show-current`
commit: !`git rev-parse HEAD`
stage: initialized
timestamp: !`date -u +%Y-%m-%dT%H:%M:%SZ`
---
```

Here `$1` is the first argument, the environment. The `` !`...` `` syntax is Bash execution, which supplies the values of `branch`, `commit` and `timestamp`. After writing the file, the command tells the user to run `/deployment-validate`.